A developer at a construction firm writes a cleanup job that resets every Slack channel's Claude configuration to the company standard. Afterward, Claude starts replying in a channel where a site manager had switched it off, and in another where subcontractors are present as guests.

The job cleared settings through the Claude Tag API, which is in beta for Claude Enterprise organizations only. Clearing means sending `null`, which makes the channel or workspace inherit the setting again. The inherited value may be more permissive than the removed one.

Two cases explain the reports. Removing a stored `false`, as on `enabled`, can turn Claude on. Removing a guest policy of `restrict`, which keeps Claude from answering while a Slack guest is in the channel, can let it answer with guests present.

The job should skip such settings where they're still wanted, since a setting left out of a request keeps its value.